**Q: We rotate our mTLS client certificate and key on disk. I thought Claude Code only picked up the new files on restart. Is that right, and can I control it?**

A restart isn't the only trigger. When an API request fails with a connection-level error, for instance a connection reset or a TLS handshake error, Claude Code re-reads the mTLS client certificate and key.

To stop that reload, set the environment variable `CLAUDE_CODE_DISABLE_MTLS_RELOAD_ON_STALE_CONNECTION` to `1`, which requires Claude Code v2.1.232 or later:

```bash
export CLAUDE_CODE_DISABLE_MTLS_RELOAD_ON_STALE_CONNECTION=1
claude
```

Once the reload is off, rotated files are loaded at only two points: the next time Claude Code applies settings, or the next startup.